**`permissionPrompt:allowBlocked` in Claude Code**

`permissionPrompt:allowBlocked` is the Claude Code keybinding action that allows the command shown in a `Blocked by auto mode` prompt. Its default shortcut is Ctrl+X Y. If the prompt offers `always allow` or `allow for this session`, that is the option the action chooses. It requires v2.1.345 or later. To give it another shortcut in `keybindings.json`, use the `PermissionPrompt` context and put Ctrl or Alt on the first key.